**Where to delete a Bundle or manage spend limits for Claude Tag**

To delete a Claude Tag Bundle or manage Claude Tag spend limits, an administrator works in claude.ai. The same holds for connecting a Slack workspace or Enterprise Grid, disconnecting one, and editing the organization's Slack defaults on the **Slack** page of Claude Tag settings. Only six settings can be changed programmatically, and any other setting is changed in claude.ai too. These tasks, among others, fall outside the Claude Tag API, the beta API offered to Claude Enterprise organizations.